**How to run `/written-consent` in the corporate-legal plugin**

These steps cover the written-consent skill of the corporate-legal plugin, published in Anthropic's anthropics/claude-for-legal repository on GitHub.

**1. Invoke the skill.** Pass `/written-consent` a description of the action that needs board approval. The skill is also intended to be used when you say "written consent", "unanimous consent", "board consent", "consent in lieu" or "UWC" (unanimous written consent), or when you describe something the board must approve without meeting.

**2. Expect your profile to load first.** Claude's opening instruction is to read the Board & Secretary section of this file:

```
~/.claude/plugins/config/claude-for-legal/corporate-legal/CLAUDE.md
```

Four items come from there: the consents repository, the resolution language, the state of incorporation and the board composition.

**3. Answer the matter question if it appears.** The skill has Claude check `## Matter workspaces` in the practice-level CLAUDE.md. In-house users have `Enabled` set to `✗` by default, in which case only practice-level context is used. If workspaces are enabled and no matter is active, you are asked which matter applies. Either reply `practice-level` or run:

```
/corporate-legal:matter-workspace switch <slug>
```

**4. Confirm if the action is flagged.** The action is identified and classified as routine or review-flag. A review-flag action brings an outside counsel warning, and your confirmation is sought before work continues.

**5. Let the precedent search run.** The consents repository is searched for the closest precedent. Where no repository exists, seed consents from the plugin's CLAUDE.md take its place.

**6. Collect the output.** The consent is drafted in house format with the precedent as its base. You receive three things: the consent draft, a signatory checklist and review prompts.